The Claude Science admin settings page, at claude.ai/admin-settings/claude-science, is where an admin turns on Claude Science (beta) once it's available for the organization. Members who see **Request access** at claude.ai/science can select it to ask their admin to do this. An organization that is still waiting for access is in a different position. Its members may be able to add their work from the standalone Claude Science app to Claude in the meantime at claude.ai/move-claude-science, if the admin allows it.